# Decision guide: planning an export from an MCP App

An MCP App can save files such as CSV files or images to the user's device. The script of a view, meaning one rendered instance of the app's UI in Claude, does this by passing the file's contents to `app.downloadFile` from `@modelcontextprotocol/ext-apps`. Four choices shape the export.

**Show an export control or a fallback?** Decide at run time, each time a view starts, since downloads aren't offered in every place where a view can appear. Once `app.connect()` has resolved, read `app.getHostCapabilities()?.downloadFile`. When it is set, show the control. When it isn't, present the content in another form, such as text that the user can copy.

**`text` or `blob`?** Both are fields for file data inside the request's `contents`.

| Data | Field | Encoding |
| --- | --- | --- |
| Text, such as a CSV file | `text` | The text itself |
| Binary, such as an image | `blob` | Standard base64, no `data:` prefix |

**Embed the file or link to it?** Embed it. Claude doesn't fetch `resource_link` items on the view's behalf, so leave them out. Claude refuses a request made up only of links, and it can also refuse one in which links sit beside files.

**One request or several?** Several files can travel in one request. If the app needs separate requests, send them in turn and wait for each result. A second request from the same view, sent while the **Download file** dialog is open, causes one of the two to end with `isError: true`.